`ListKeys`, `GetKey`, and `UpdateKey` are IAM actions for viewing and editing customer-managed encryption key (CMEK) registrations on Claude Platform on AWS, meaning the organization's record of registered AWS KMS key ARNs.

```text
ListKeys   GET  /v1/organizations/external_keys
GetKey     GET  /v1/organizations/external_keys/{id}
UpdateKey  POST /v1/organizations/external_keys/{id}
```

The `{id}` placeholder is filled with the KMS key ARN after URL encoding. All three actions are account-scoped, so grant them with `Resource: "*"`.